**How is the output divided when a response gets cut off?**

*I'm sketching a data model for paused Claude API responses under the Resumable Messages beta. If Claude finishes one block and gets interrupted in the second, what lands where? And can either field be empty?*

At `max_tokens` or the server timeout, the finished block goes in `content`, and the interrupted one appears in the list `incomplete_content`, shown from its start as an item such as `incomplete_text`.

Your model should allow both fields to be empty:

| Field | Empty when |
| --- | --- |
| `content` | No block completed before the stop. |
| `incomplete_content` | The stop fell between blocks, or inside a `redacted_thinking` block. |

An empty `incomplete_content` therefore has two possible causes, and it doesn't prove that the response stopped on a block boundary.